"Can one key vault serve both apps?" asks the developer at a garden-supply retailer. The plant-care advisor runs on Claude Platform on AWS, the catalog-description writer runs on Claude Models on Google Cloud (Anthropic managed), and the team would like to hold the encryption keys for each.

The feature is customer-managed encryption keys (CMEK), available with Enterprise Frontier Safeguards (EFS), which is in beta. Each platform uses the key service of its own cloud, so the retailer needs two setups. The plant-care advisor's key goes in AWS KMS, since that is how Claude Platform on AWS offers customer-managed keys. The catalog writer's key goes in Google Cloud KMS, and its bucket is in Google Cloud Storage. Before attaching either one, the developer should check which features a key turns off, because attaching a key can't be undone.